**What happens to a tool result after a remote MCP server returns it**

A remote Model Context Protocol (MCP) server describes its tools, Claude calls one during a Messages API request, and the server sends back a result. Both the tool definitions and the execution results count as data exchanged with the server, and Anthropic retains them according to its standard data retention policy. Having a zero data retention (ZDR) arrangement changes nothing for this data, because the feature that carries it, the beta MCP connector, is not covered by ZDR.